**My deny rules work in `packages/api/`, but once Claude Code makes a worktree it happily reads `dist/` again. Bug?**

This is expected. In a worktree created from a session you started in `packages/api/`, the working directory becomes the worktree root, so `packages/api/.claude/settings.json` is not loaded there. Your `Read` deny rules need a second copy in the repository root's `.claude/settings.json`, where worktree sessions pick them up:

```json
{
  "permissions": {
    "deny": [
      "Read(./**/dist/**/*)",
      "Read(./**/build/**/*)"
    ]
  }
}
```

You don't have to duplicate `additionalDirectories`. That entry applies when you launch directly from `packages/api/`, and inside the worktree the sibling packages are reachable without it.